**Q: A classifier sometimes refuses my Claude API requests. Is there a way to get an answer from another model without writing a retry loop?**

Yes. Server-side fallback, a beta feature of the Claude Messages API, does the retry for you. When a request is refused, the API reruns it on a different model within that same API call. Your user waits for one round trip, and your application has no retry code to write or maintain. You turn it on with the `fallbacks` field and the `server-side-fallback-2026-07-01` beta on a supported model such as `claude-opus-5-6`. The response names the model that produced the answer, so you can always tell who replied. Some refusal categories are excluded from the retry.